Ten rounds pass, every time, before a Java ferry-timetable assistant gives up without a usable answer. A look at the code shows a settings update at the top of the loop body that runs on each pass.

In the Java SDK tool runner (beta), `setNextParams()` called inside the loop makes the runner skip its automatic append and discard the message it just yielded. Calling it unconditionally throws away every turn, leaving only the `.maxIterations(10L)` bound to stop things. Restrict the call to one branch, such as a response cut off at `max_tokens`:

```java
for (BetaMessage message : runner) {
    if (BetaStopReason.MAX_TOKENS.equals(message.stopReason().orElse(null))) {
        runner.setNextParams(runner.params().toBuilder()
            .maxTokens(Math.min(runner.params().maxTokens() * 2, 8192))
            .build());
    }
}
```

Add a `break` for when the limit reaches its ceiling. Turns that complete normally fall through untouched. The runner appends them itself and exits once no tool calls remain, so the loop converges.